**Why does Qodo consider Claude suitable for enterprise software work?**

Qodo Product Manager Avishay Bikowsky gave two reasons in Anthropic's customer story: depth of reasoning and respect for an organization's constraints. His words were: "Claude's ability to reason deeply and respect organizational constraints makes it a strong foundation for enterprise-grade development." The remark appears where the story discusses Qodo's future plans, which included ensuring quality across entire codebases, legacy systems among them. Qodo uses Claude to review, test and validate code written by humans or AI.